A print shop's developer writes a test asserting that every cloud session fetched for one Claude Enterprise project carries the same product label. It passes on a fresh project and fails on the shop's oldest one.

The assertion is wrong. On the Compliance API remote session list (`GET /v1/compliance/apps/sessions/remote`), `product_surface` identifies the product that created a session. The `project_ids[]` filter, which takes projects in the new projects experience, returns the project's conversation and threads as `claude_projects`, but it can return two other kinds of session as well. Most sessions that moved in from a classic project are included. Scheduled task runs with their own session can appear if they started on or after November 24, 2026.

Both kinds keep their own `product_surface`, such as `cowork_remote`, or `null` for a Claude Code scheduled task run. The code should accept `null` and pass unrecognized values through.